Client-side errors in a Model Context Protocol (MCP) integration can be investigated with Chrome DevTools running inside Claude Desktop. Getting access takes one setting, `allowDevTools`, with the value true, stored in a file named `developer_settings.json`. A Windows user creates that file from PowerShell:

```powershell
'{"allowDevTools": true}' | Set-Content "$env:AppData\Claude\developer_settings.json"
```

A macOS user writes it into the Claude folder under Application Support:

```bash
echo '{"allowDevTools": true}' > ~/Library/Application\ Support/Claude/developer_settings.json
```